Human capacity, subject matter expertise, trust, and real internal processes all go into a lasting nonprofit AI product, in the view of one product leader. Such a product has to sit inside the organization, link to the wider human-centered ecosystem around it, and give information that is verifiably accurate and helpful. That is far more difficult than simply pointing AI at a problem, even though scaling this way can appear simple. The assessment is from Laura Liibbe of the National Domestic Workers Alliance, the group behind the Claude-based tool Ask Aya, speaking with Anthropic.